`rename` is the Claude API memory tool command that renames or moves a file or directory, from `old_path` to `new_path`.

```json
{
  "command": "rename",
  "old_path": "/memories/draft.txt",
  "new_path": "/memories/final.txt"
}
```

On success your client-side handler returns `"Successfully renamed {old_path} to {new_path}"`. An existing destination must not be overwritten. If something is already at `new_path`, return `"Error: The destination {new_path} already exists"` instead.